An eval that grades a Claude-powered app on a judge score and a float, with no binary metric, gets whichever is listed first as its headline in the hill-climbing report. Adding a `binary`-kind metric changes that, since the earliest binary entry then wins wherever it sits. In this example `quality` leads as `metrics[0]`:

```json
"metrics": [
  {"id": "quality",   "kind": "judge"},
  {"id": "verbosity", "kind": "float", "better": "lower"}
]
```

The ordering is controlled through the `metrics` list in `_state.json`, the loop's state file.